**I've heard an agent can brief you before an allocator meeting and then update the CRM afterward. Is that really both ends?**

It is both ends, as Anthropic's guide "The AI investment firm" describes the meeting-preparation use case for investor relations teams. Before an allocator meeting, an agent compiles three things: the relationship history, recent communications, and likely questions. After the meeting, the agent logs the notes and follow-ups in the CRM, the firm's customer relationship management system. The guide groups this work with handling investor requests, as one of the main use cases in which investor relations and fundraising teams work with Claude.